**Citations or whole documents?**

*For a market-briefing app, I figured Claude's web search would cover everything, including reading the annual report PDFs I point it at. One tool or two?*

Two, because the jobs differ. The web search tool looks across the web for information beyond Claude's knowledge cutoff and returns it with cited sources, which suits the recent-developments part of a briefing. The web fetch tool retrieves the full content of webpages and PDF documents that are specified, which suits those annual reports. In the Claude API, both `web_search` and `web_fetch` are server tools: Anthropic runs them on its own infrastructure, and your application needs no handler code for either.